**Q: My team has its own skills for commits and pull requests. How do we remove Claude Code's default git guidance? We've got `includeGitInstructions` in settings already.**

Use the environment variable `CLAUDE_CODE_DISABLE_GIT_INSTRUCTIONS`. A value of `1` removes the built-in commit and PR workflow instructions from Claude's context, which suits teams that use their own git workflow skills. The git status snapshot is removed from context along with them.

```json
{
  "env": {
    "CLAUDE_CODE_DISABLE_GIT_INSTRUCTIONS": "1"
  }
}
```

As for your existing configuration, the variable takes precedence over the `includeGitInstructions` setting when it is set. If the two disagree, Claude Code follows the variable.